A travel agency's itinerary generator has run on `claude-opus-4-5` without trouble. The maintainer is planning upcoming work and needs to know how long that model will last and what should follow it.

Claude Opus 4.5 is deprecated, meaning that it is retiring soon, and its retirement date is 2027-01-22 (January 22, 2027). That date holds for the Claude API, Claude Platform on AWS, Claude Models on Google Cloud (Anthropic managed) and Microsoft Foundry. Amazon Bedrock and Claude Models on Google Cloud (Google managed) set their own schedules. The suggested replacement is Claude Opus 5.6. The agency calls the Claude API directly, so the maintainer schedules the move from `claude-opus-4-5` to `claude-opus-5-6` ahead of the deadline.